**The Commands section template (claude-md-improver)**

The Commands section, as defined in the templates of the claude-md-improver skill from Anthropic's claude-md-management plugin, documents the essential commands for working with a project in its CLAUDE.md file. It is a table with two columns, Command and Description. Five placeholder rows cover installing dependencies, starting the development server, the production build, running tests, and linting or formatting code.

```markdown
## Commands

| Command | Description |
|---|---|
| `<install command>` | Install dependencies |
| `<dev command>` | Start development server |
| `<build command>` | Production build |
| `<test command>` | Run tests |
| `<lint command>` | Lint/format code |
```